# Worked example: a first monthly cost report, one error at a time

A tenant administrator in Claude for Government wants October's estimated cost for each organization. The tool for this is a tenant usage key (beta), which reads usage and estimated cost across a tenant's organizations through the Analytics API.

**First attempt: 400 `tenant_usage_keys_disabled`.** The tenant's **Tenant usage keys** setting is off. The administrator opens **Settings > Config** in the tenant admin portal, expands **Tenant usage keys** under **Admin Console**, turns on the switch, and clicks **Save changes**.

**Second attempt: 403 `missing_scope` for `read:analytics`.** The key in use wasn't created for usage reports. In **Settings > Admin API keys**, the administrator selects **Usage and cost reports** under **This key can read** and creates a new key.

**Third attempt: 400 `<parameter> is not available to a tenant's key`.** The script was adapted from a single organization's report and still sends a parameter that tenant keys refuse. The placeholder in the message stands for that parameter's name. The choices are to drop it or to use an organization's key, and since this report spans organizations, the administrator drops it.

**Fourth attempt: 400 `organization_excluded`.** One organization has **Tenant usage keys** saved as off on its own Config page. (A related code is `all_organizations_excluded`.) To read the rest, the administrator could name them in `organization_ids[]` or add `allow_excluded_organizations=true`. To read every organization, they would choose **Must use this value** for **Tenant usage keys** on the tenant Config page and save. They add the parameter:

```http
GET https://<claude-for-government-host>/gateway-api/v1/organizations/analytics/cost?starting_at=2026-10-01T00:00:00Z&ending_at=2026-11-01T00:00:00Z&group_by[]=organization_id&allow_excluded_organizations=true
x-api-key: <your-tenant-usage-key>
anthropic-beta: analytics-usage-cost-2026-08-24
```

In the response's `organizations`, the excluded organization shows `included` as `false` and `excluded_because` as `tenant_usage_keys_off`. Its usage isn't in `data`.